Where data must be processed is the question to settle before leaving Vertex AI for the Anthropic-operated Claude API on Google Cloud. The destination has a single location, `global`, with nothing equivalent to a regional or multi-region endpoint, though sending `inference_geo: "us"` on every request gives US-only inference. If that fits, finish first-time setup and grant `roles/claude.user`. The code changes follow: use the beta Google Cloud client, supply project and workspace IDs, and rewrite older `<model>@<date>` IDs as `<model>-<date>`. Those steps complete a migration to Claude Models on Google Cloud (Anthropic managed).